**I've built agents for a while, and my rule has always been that the toolset is frozen once a cached conversation starts. Still the case with Claude?**

The `tools` array should stay frozen, but what Claude can use no longer has to. Mid-conversation tool changes, a beta feature of the Messages API on models such as `claude-opus-5-6`, let you alter tool availability between turns with the prompt cache intact. Declare the full tool set in `tools` up front and leave that array unchanged. Then append `role: "system"` messages whose content holds a `tool_addition` block to offer a tool or a `tool_removal` block to withdraw one.

A beta header is required: `inline-tools-2026-09-15` or `mid-conversation-tool-changes-2026-07-01`. Platform support differs between the two, and where both are accepted, send `inline-tools-2026-09-15`.